Near the limit of the context window, a long Claude API conversation can have its earlier turns summarized by the server into a single kind of block. That behavior is called compaction, and the block it produces is a compaction block. An agent working through a lengthy debugging conversation that is likely to reach or exceed the window is a fit. Developers who adopt it must treat their `response.content` handling as critical, and should expect its effect within the current session only.